GleanMark, the trademark research plugin for Claude, has two levels of access. Public research works without any account. When the user is signed in with a GleanMark account, Claude gains further abilities: it can run knockout searches, and it can read that user's own portfolios, clients and deadlines. These signed-in abilities apply within the user's plan.